A mobile developer dislikes panels that appear on their own and then have nothing to show. He asks whether Claude Code's `diff` mod can interrupt him with a blank pane.

When the mod opens its pane unasked, it first starts its own fetch of the changes, after any fetch already running. The pane opens only if that fetch succeeds, lists a file, and he has not opened or closed the pane in the meantime. An unasked open therefore never lands on an empty state such as `No changes this session` or `Diff unavailable`.

If the pane stays shut, the mod asks again. When an edit or shell command landed during the fetch, it asks as that fetch ends; otherwise it asks at the next edit or shell command that lands.